**Making a client-side retry cost the same as staying on Claude Opus 4.8**

After a safety classifier blocks Claude Fable 5, a retry built in the client can cost what it would have if the conversation had been on Claude Opus 4.8 all along. For that, the prompt-shaping fields `system`, `messages` and `tools` must match the blocked request exactly, and the call must carry `anthropic-beta: fallback-credit-2026-06-01`. The last ingredient is the token from the blocked response's `stop_details`, sent at the top level as `fallback_credit_token`, which moves the cached prefix to cache-read pricing.